If you need to examine message payloads or connection timing while debugging a Model Context Protocol (MCP) integration in Claude Desktop, open Chrome DevTools inside the app and go to the Network panel. When the thing to inspect is an error on the client side, switch to the Console panel instead. Both panels depend on first setting `allowDevTools` to true in a `developer_settings.json` file.